Cache isolation and durable origin are requirements of SEP-2640, the Model Context Protocol (MCP) Skills Extension (created 2026-04-23, status Final). A host that caches MCP-served skill content on disk MUST use a location excluded from every filesystem-skill discovery path. It MUST treat content loaded from there as having arrived over MCP for the no-implicit-local-execution rule, which requires explicit per-skill user approval before host-side code runs. That holds after a host restart and after the originating server is disconnected. Hosts SHOULD remove a server's cached skill content when the user removes that server.